An indie developer wants to shrink what her fitness-coaching bot spends on the Claude API. Her plan is to replay 500 saved conversations once as things stand, then again after each of five changes. She has filed this under testing and assigned it no money.

Those six passes are billed. In a Claude API cost optimization, every run that exercises the model spends real API money: the baseline, which measures current cost and quality, and each lever's validation pass, which checks one change against it.

She should work out the expected cost of each run before starting it, or fix one measurement budget for the whole series. The expense also shapes the shortlist. A lever whose savings ceiling is a small fraction of the bill, or that would not repay the runs needed to validate it, does not earn an evaluation cycle.